When an OAuth token endpoint's response and the token inside it disagree about expiry, a self-hosted Claude Managed Agents server believes the sooner one by default. For example, if the `exp` claim is ten minutes away and the response's `expires_in` gives an hour, the model gateway token's lifetime is ten minutes. To go by the `exp` claim alone and disregard the response field, change `inference.credentials.exchange.expiry` (`CMA_INFERENCE__CREDENTIALS__EXCHANGE__EXPIRY`) from `expires_in` to `jwt_exp`. The setting applies only to the `oauth_exchange` credential supplier.